Hiding thinking from view does not remove it from a Claude API task's output token count: thinking tokens are counted whether displayed or not. Producing less output, thinking included, is one option for cutting a task's duration. A developer can also make fewer calls, get each response to start sooner, raise the rate at which tokens arrive, or trim work done outside the model, such as tool execution. Those options make up the five ways to shorten a task.